How many workers should be set up before a railway operator's agent reads a year of track inspection notes, and who tears them down afterward? The developer had budgeted a sprint for that plumbing. In Claude Managed Agents (beta), the server handles both ends. During a workflow run, which is one execution of a program the agent wrote to run many agents, the server creates a session thread for each agent as the workflow needs it. It then archives every one of those threads no later than the end of the run, so the application doesn't need to archive them.

Archiving is not removal. An archived thread remains in the session's thread list with status `terminated`. If the operator's screen should show only live work, it filters out that status; a history view can keep those entries.